Marco's Ruby storefront sells handmade ceramics, and a background job has Claude write a description for each new mug or bowl. He wants the job on Anthropic's newer API revision and is looking at his gem list, unsure which release gets him there.

He should upgrade the `anthropic` gem to version 2.0.0, the first release of the Ruby SDK that uses Claude API version `2026-10-21`. The gem version decides this because an Anthropic SDK uses the API version that was current when its major version was released.

Upgrading is the first of three migration steps from `2023-06-01`. Marco next reviews the breaking changes: if his job passes `temperature`, `top_p`, or `top_k`, he removes them, since the latest major SDK versions no longer have those parameters. He also makes the code changes that the new gem version needs, tests against `2026-10-21`, and deploys the gem upgrade with his fixes.